What you see in a Claude Code session can be traced back to files in a plugin's directory. Take an example plugin called `my-plugin`. Typing `/my-plugin:review` runs the skill stored at `skills/review/SKILL.md`, and the name `my-plugin` is set by the manifest, `.claude-plugin/plugin.json`. The tools Claude gains come from the MCP server added by `.mcp.json`. The subagent available for delegation is defined in `agents/reviewer.md`. Hooks that fire on lifecycle events are kept in `hooks/hooks.json`.